`DISABLE_AUTO_COMPACT` and `ANTHROPIC_BASE_URL` are two environment variables that can be set through the `env` key of a Claude Code `settings.json`. Giving the first the value `"1"` turns off automatic compaction of the conversation. Giving the second a proxy URL routes API requests through that proxy. Values in `env` are strings, so `"1"` is quoted.

```json
{
  "env": {
    "DISABLE_AUTO_COMPACT": "1",
    "ANTHROPIC_BASE_URL": "https://proxy.example.com"
  }
}
```